A developmental biologist has a matrix of open chromatin regions per cell, but her collaborators think in genes and find peak coordinates hard to read. The PeakVI reference in the scvi-tools skill of Anthropic's bio-research plugin converts peaks into gene activity scores with `compute_gene_activity(adata, peak_gene_map)`.

The function requires peak-gene annotations, which she supplies as `peak_gene_map`, a dict mapping peaks to genes. For each gene, it finds the mapped peaks present in `adata.var_names` and sums their accessibility in every cell. The core lines, with `peak_idx` holding those peaks' column positions, are:

```python
gene_matrix[:, i] = np.array(adata.X[:, peak_idx].sum(axis=1)).flatten()

adata_gene = ad.AnnData(
    X=csr_matrix(gene_matrix),
    obs=adata.obs.copy(),
    var=pd.DataFrame(index=genes)
)
```

She gets back a new AnnData whose sparse `csr_matrix` is cells by genes. The original `obs` is copied over, so her cell annotations carry across to the gene-level object.